**Would enabling Enterprise Frontier Safeguards be a shortcut to Cyber Verification Program access on Bedrock? We don't have any exemption.**

No. On Amazon Bedrock, Enterprise Frontier Safeguards (EFS, in beta) doesn't make the Cyber Verification Program available by itself. EFS keeps stored prompts and responses in your organization's own cloud account, but the program's requirement on Bedrock is something else: a data retention exemption that covers the program. That exemption is Anthropic's authorization to use Claude Fable or Claude Mythos models under Legacy ZDR.

Since you have none, contact your Anthropic account team to go over your options. Organizations without an account team can reach the Anthropic sales team at https://claude.com/contact-sales.